An escape room designer wants a Ruby tool to suggest well-known numbers for lock clues, and each room holds no fewer than three locks and no more than five. She first tries to squeeze those limits inside the brackets of the array type.

With structured outputs on Claude Platform, where a JSON schema describes the shape of Claude's reply, the Ruby SDK expects the limits elsewhere. `Anthropic::ArrayOf[T]` names the element type and nothing more, so `min_items:` and `max_items:` do not belong on it. They are keywords on the `required` or `optional` line that declares the field:

```ruby
class FamousNumber < Anthropic::BaseModel
  required :value, Float
  optional :reason, String
end

class Output < Anthropic::BaseModel
  required :numbers, Anthropic::ArrayOf[FamousNumber], min_items: 3, max_items: 5
end
```

Written this way, `numbers` asks for three to five `FamousNumber` objects. Structured outputs is a stable feature, and Claude Opus 5.6 is among the supported models.